**Cost projections built by Claude from vendor proposals**

Claude can find and extract data from vendor proposals and use it to build financial models that project future costs as a business scales. One use is a breakeven analysis: Claude can work out the team size at which a vendor's flat rate becomes cheaper than another vendor's per-employee model. It can also chart total cost over a range of team sizes, such as growth from 20 to 50 employees, when a follow-up prompt asks for it.